**Telling full eligibility from eligibility with a brief artifact**

If a Claude API feature stores neither your prompts nor Claude's outputs yet has to hold a limited technical artifact for a short time, Anthropic's eligibility tables identify the artifact under Details and rate the feature "Yes (qualified)". A feature that is fully eligible under an arrangement gets "Yes". Under legacy zero data retention (Legacy ZDR), that "Yes" extends to Covered Models, the models with a 30-day retention requirement such as Claude Fable 5.2, only for organizations that qualify to use the model under Legacy ZDR.